**Sorting Claude API error responses by code, status or range in Rust**

To group all 4xx or all 5xx responses from the Claude API, Rust code guards a `CallError::Api(error)` arm with `error.is_client_error()` or `error.is_server_error()`. A 429 alone is selected by `error.kind() == ApiErrorKind::RateLimit`. One specific cause, such as the spend cap, is selected by `error.error_code() == Some(&ErrorCode::EnforcedSpendLimitReached)`, using `ErrorCode` from the Anthropic Rust SDK's `anthropic::error`. A 4xx arm placed above the 429 arm would take those errors, because matching stops at the first success.

```rust
// err is a CallError
match err {
    CallError::Api(error) if error.kind() == ApiErrorKind::RateLimit => { /* narrower */ }
    CallError::Api(error) if error.is_client_error() => { /* broader */ }
    _ => {}
}
```